A solar installer's crews can already ask Claude about job schedules, and now they want answers about panel warranties too. The warranty data sits behind a second internal MCP (Model Context Protocol) server, and the developer assumes the company's Claude Enterprise MCP tunnel will pick it up without changes.

Each additional server takes two pieces of setup. The first is a route in the tunnel stack, a line of configuration that maps a name to the server's internal URL. The second is one custom connector in claude.ai, added by a person with the Owner or Primary Owner role. The developer writes the route and then asks an Owner to create the connector.

If a teammate had already routed the warranty server and nobody had created its connector, the route would stay as it is, and adding the connector would be the only remaining step.